**Reviewing a change that adds a Claude Tag allow entry for a host we already authenticate to with a Bundle credential. Harmless duplicate, or reject?**

Reject it if the credential already matches those requests. In an Anthropic-hosted environment, a matching credential lets a request through by itself at the level that decides, so the allow entry isn't needed for them, and it adds a risk.

Usually nothing visible changes: a request that an allow entry passes still picks up the matching credential, even one from a wider level such as the workspace or organization. That isn't guaranteed everywhere. In some Slack channels, for example those with channel-only access, the request can leave without its credential. The Claude Tag API that adds these entries is in beta and open to Claude Enterprise organizations only.